**Q: Suppose a repo has a symlink checked in that points outside the project, and Claude Code runs a shell command that writes to it. Does the write just go through?**

Claude Code 2.1.287 (October 1, 2026) changed this case so that the write waits for a person. The change covered a shell write through a repo-committed symlink when it lands either on a sensitive file or outside the working tree. In both situations, Claude Code names where the write lands, so you see the real destination behind the link before deciding. The release applied this handling to command lines with a `~` target too.